**I set "All connectors" to "Blocked" expecting web search to disappear too. Why is it still there?**

Connector permissions don't cover built-in tools. In a Claude Enterprise custom role, the Connectors tab governs only the connectors your organization has added. Built-in features such as web search and code execution are governed on the role's Capabilities tab, so that is where you turn web search off for the role. Keep in mind that permissions are additive: if another of the member's custom roles grants web search, they keep it. The role's settings also apply only to members whose role is set to "Custom."